**I kicked off a batch of sessions first and only then added `session.budget_reached` to my endpoint's event list. Some had already paused. Will those notifications catch up?**

They won't. Claude Managed Agents (beta) delivers a webhook event only to the endpoints that are subscribed to its type at the moment it's emitted. An event emitted while no endpoint is subscribed to that type is never delivered, and subscribing afterward doesn't backfill it.

For the sessions that paused before you subscribed, list or fetch them through the API to see their state. Next time, reverse the order and subscribe to an event type before you need it, which here means adding `session.budget_reached` to the endpoint before starting the sessions.